Claude Sonnet 4.6's input-to-output capability is listed as "Text and images → text". A prompt to this legacy Sonnet model can include written content, images, or both, within a context window of 1M tokens. What the model generates in return is text, even when the prompt contained images. On the Claude API the model is selected with `claude-sonnet-4-6`.